While cleaning up an internal HTTP client, Ines finds a hard-coded beta header on the call that fetches a plugin marketplace for her Claude Enterprise organization. She wonders whether deleting it will break anything.

The call is Get Plugin Marketplace, part of the Plugins API in the Claude API. It accepts `anthropic-beta: ce-plugins-2026-09-01` but does not require it. Ines may keep the header or remove it. If she removes it, the request has to carry `anthropic-version`, because a request without the beta header must send that one. A request of this kind looks like this:

```bash
curl https://api.anthropic.com/v1/organizations/plugin_marketplaces/$MARKETPLACE_ID \
    -H 'anthropic-version: 2026-10-21' \
    -H "Authorization: Bearer $ANTHROPIC_API_KEY"
```

Before she merges the cleanup, she should confirm that her client sets `anthropic-version` on this request.